**I've set up a few MCP connectors before and like to know what the assistant can actually call. Which tools come with the Zoho Billing one?**

The Zoho Billing MCP connector, listed in the Claude marketplace, provides four tools:

- `ZohoMCP_executeTool`
- `ZohoMCP_getFeatures`
- `ZohoMCP_getSchema`
- `ZohoMCP_listTools`

All four names share the `ZohoMCP_` prefix, followed by `executeTool`, `getFeatures`, `getSchema` or `listTools`. None of the names refers to a particular record type, even though the listing says the connector can manage customers, subscriptions, invoices, payments, plans, and related billing records. Those four are the complete set shown under the Tools heading of the Zoho Billing listing.